**An organization webhook endpoint object in JSON**

An organization webhook endpoint (Claude API, beta header `webhooks-2026-10-07`) has this shape:

```json
{
  "id": "wep_011CZkZDf8HnUq2mTxRbVn4s",
  "url": "https://example.com/anthropic-webhooks",
  "name": "Enforcement actions",
  "description": "",
  "enabled_events": [
    "user_profile.enforcement_action_opened",
    "user_profile.enforcement_action_resolved"
  ],
  "state": "enabled",
  "disabled_reason": "",
  "created_at": "2026-10-20T19:00:00Z",
  "updated_at": "2026-10-20T19:00:00Z"
}
```

The `signing_secret` field, a value prefixed with `whsec_`, is absent here. Only two responses carry it, the one that creates the endpoint and the one that replaces the secret, so store it securely when you get it. Delivery of the two user profile events shown isn't live: you can register for them, but Anthropic doesn't send them.